A Windows administrator at a manufacturer added a Claude Code policy to the registry. Afterward, some of the rules she had set for Claude Desktop seemed to vanish, and on one PC with a typo in the policy, coding sessions wouldn't start.

Both symptoms trace to one change. Claude Desktop v7.37095.0 (2026-11-24) changed how Claude Code on Windows, outside WSL, reads `HKLM\SOFTWARE\Policies\ClaudeCode` in third-party (3P) deployments. Like `managed-settings.json`, that key can replace some Desktop managed settings. This entry, in each one that exists, usually prevents that:

```json
{
  "parentSettingsBehavior": "merge"
}
```

With both the registry key and `managed-settings.json` in use, she adds the entry to both. Claude Code won't start on invalid JSON in the registry key, so she also corrects the typo.